**Could someone show a complete setup for using a Bedrock custom model as Opus in Claude Code?**

*I have the ARN. I'd love a readable menu entry and working thinking features too.*

Four environment variables cover it:

```bash
export ANTHROPIC_DEFAULT_OPUS_MODEL='arn:aws:bedrock:us-east-1:123456789012:custom-model/abc'
export ANTHROPIC_DEFAULT_OPUS_MODEL_NAME='Opus via Bedrock'
export ANTHROPIC_DEFAULT_OPUS_MODEL_DESCRIPTION='Opus 4.7 routed through a Bedrock custom endpoint'
export ANTHROPIC_DEFAULT_OPUS_MODEL_SUPPORTED_CAPABILITIES='effort,xhigh_effort,max_effort,thinking,adaptive_thinking,interleaved_thinking'
```

The first line pins the `opus` alias to the Amazon Bedrock custom model ARN, so substitute your own. The second and third set the friendly name and description shown in the `/model` picker. The last line declares the model's capabilities, which matters because ARNs often don't match the patterns Claude Code uses to enable features. List the capabilities your model actually supports, since Claude Code enables the listed ones and disables the rest.